**Q: VS Code says my folder is in Restricted Mode, and the Claude icon isn't showing. Are those connected, or should Claude Code still run?**

They can be connected. The Claude Code VS Code extension doesn't work in Restricted Mode, which is part of VS Code's workspace trust feature. That makes workspace trust one of the things to check when the Claude icon is missing from the top right of the editor or the Activity Bar.

If you trust the folder, open the Command Palette with `Cmd+Shift+P` (Mac) or `Ctrl+Shift+P` (Windows/Linux) and run **Workspaces: Manage Workspace Trust**. Take this step only for a folder you do trust. As long as it stays in Restricted Mode, the extension won't work there.